Nobody at the sports league ever turned Claude on in the playoffs channel directly, so its developer is surprised when removing the channel fails. The Claude Tag API (beta, Claude Enterprise organizations only) returns `400` with the code `slack_channel_enabled`:

```text
id: Claude is on in this channel; set `enabled` to false on the channel and then remove it
```

The refusal applies whether the channel's own setting or an inherited setting turns Claude on, and here the setting is inherited. Removal takes two steps in order: set `enabled` to false on the channel itself, and then remove the channel.

One group is exempt. An organization under a restricted compliance configuration, such as zero data retention, can remove a channel while Claude is on in it.